From a `Stop` or `SubagentStop` hook, a TypeScript Agent SDK application can list background tasks and session crons. Entries in `background_tasks` supply `id`, `type`, `status` and `description`, and may include `command`, `agent_type`, `server`, `tool` or `name`; their type is `BackgroundTaskSummary`. Entries in `session_crons` supply `id`, `schedule`, `prompt` and the boolean `recurring`, under the type `SessionCronSummary`. Either array can be absent from the input.

```typescript
function listWork(input: StopHookInput | SubagentStopHookInput) {
  for (const task of input.background_tasks ?? []) {
    console.log(task.id, task.status, task.description);
  }
  for (const cron of input.session_crons ?? []) {
    console.log(cron.id, cron.schedule, cron.recurring);
  }
}
```